Anyone who opens `managed_agents/roadtrip_planner` in anthropics/claude-cookbooks will find a README headed "Road trip planner has moved". The README redirects readers to another Anthropic repository on GitHub, anthropics/claude-quickstarts, where the example now lives in the folder `managed-agents/roadtrip-planner`. The example that made this move is the road trip planner, a runnable app built on Claude Managed Agents.